Scripts for a podcast show-notes generator have multiplied, and each one carries its own pasted copy of the Google Cloud project name and workspace. The developer wants to set both values once per shell and have her application code and her terminal commands agree.

Claude Models on Google Cloud (Anthropic managed), the Claude API run by Anthropic and reached through a Google Cloud project, has two environment variables for this. The SDK client, which is in beta, and the `ant` CLI both pick them up:

```bash
export ANTHROPIC_GOOGLE_CLOUD_PROJECT="my-project-id"
export ANTHROPIC_GOOGLE_CLOUD_WORKSPACE_ID="wrkspc_01AbCdEf23GhIj"
```

She replaces the placeholders with her project ID and with the workspace ID from **Settings > Workspaces** in the Claude Console. Her `ant` CLI should be on the latest version, since a version without support for this offering ignores the `ANTHROPIC_GOOGLE_CLOUD_*` variables.